Three weeks into a job at an architecture firm, a project coordinator knows that someone decided on a new supplier last spring. He cannot tell whether the decision was recorded in an email, a chat thread, a document or the wiki, and he is tired of looking in each place separately.

The enterprise-search plugin in Anthropic's anthropics/knowledge-work-plugins repository is built for this. It finds anything across email, chat, docs and wikis, with one query across all of a company's tools.

Its connectors, which wire Claude to external tools through MCP servers, are Slack, Notion, Guru, Jira, Asana and Microsoft 365. He installs the plugin in Claude Cowork from claude.com/plugins, and it is also compatible with Claude Code. If the firm's tools differ from that list, the plugin's `.mcp.json` file can be edited to point at its specific tool stack.